**Can we kick someone out of their Claude sessions without deleting them from our org?**

Yes, if your organization is on Claude Enterprise. On Nov 5, 2026, Anthropic's Claude changelog announced a beta endpoint in the Admin API that signs one member of a Claude Enterprise organization out of Claude with a single API call. Signing out and removal are separate things here: the call ends the member's sessions and trusted devices, but the person remains a member of your organization. The changelog entry is titled "Sign a member out of Claude by API" and marks the feature as beta, with Enterprise as the account type.